All traffic from a print shop network's order-summary bot goes through the workspace that came with the account, and the owner asks a developer to "just switch the safeguards on there."

That workspace is the Default Workspace, which can't use Enterprise Frontier Safeguards (EFS). On Claude Models on Google Cloud (Anthropic managed), this beta feature starts with a new workspace, created at `https://platform.claude.com/settings/workspaces` in the Claude Console, even when the organization has other workspaces already.

For the new workspace, the developer selects the **Enterprise Frontier Safeguards** card, selects the storage, adds a customer-managed key if the company uses one, and saves a single time after all choices are made. The bot shouldn't be redirected yet: no requests go to the workspace until the setup check, the final part of setup, is reached.